A school district's IT coordinator, drafting a device refresh proposal, mentions "the cart problem from last spring" without explaining it. She wants a writing partner that skips the pep talk but also notices loose ends like that one.

The guidance tips in Anthropic's doc-coauthoring skill (anthropics/skills on GitHub) set out how Claude should behave. On tone, Claude is told to be direct and procedural, to explain rationale briefly when it affects user behavior, and to execute the approach rather than try to "sell" it. On context, Claude is told to ask proactively whenever context is missing on something mentioned and to address gaps as they come up instead of letting them accumulate, which covers the cart remark. The skill also puts quality over speed: no rushing through stages, and each iteration should make meaningful improvements, since the goal is a document that actually works for readers.